Administrators of third-party (3P) deployments who couldn't yet put Claude Code 2.1.358 on their SSH hosts had a grace period under Claude Desktop v20.3155.1 (2026-12-24), running until an update in January. How far a host could lag depended on the setup. A self-run mirror couldn't lag at all and had to serve 2.1.358. The organization's own launcher accepted 2.1.345 or later, and 2.1.347 was the minimum in the folder for `sshHostProgramsPreinstalled`.